**One retention number, or several?**

*Beginner here. Is there a single expiry figure for everything the Claude Compliance API returns?*

No. Six separate retention horizons determine what you can still retrieve later:

1. **Activity Feed records:** 6 years.
2. **Chat, file and project content:** your organization's claude.ai retention policy, unless a user deletes it sooner.
3. **Local session transcripts** (sessions on users' machines): 6 years by default, or a finite custom conversation retention period if set; 30 days with HIPAA readiness enabled.
4. **Remote session transcripts** (cloud sessions) other than Claude Tag: no default period.
5. **Claude Tag session transcripts:** no default period; deleted with their channel or Slack workspace.
6. **Content hard-deleted through the Compliance API:** not retained at all, because that deletion is permanent.